**Read controls for local Claude Code sessions**

`permissions.deny` is the managed setting where admins place Read deny rules for sensitive paths, which Anthropic's enterprise guide to securing coding agents (November 23, 2026) gives as the baseline for limiting what a local Claude Code session can read. The locked configuration, which can't be changed at the developer level, goes further by restricting file-tool reads to the project and blocking listed paths. It uses two settings:

```
permissions.blockReadsOutsideWorkingDirectories
sandbox.filesystem.denyRead
```